Tomasz builds a translation service on the Claude Developer Platform. He wants a say in where his requests are sent, and he has been sketching a plan to move his own servers around in the hope of influencing it.

The Claude Developer Platform lets its users select their traffic routing location, which is the direct way to make that choice. Without an agreement or instruction from the customer, Anthropic may by default route traffic to select countries in the US, Europe, Asia and Australia. Tomasz should keep two caveats in mind when he describes the choice to his team. Data is stored in the US. Anthropic may also process data for internal processes, such as safety-related review, product support or incident response, in countries where Anthropic or its affiliates operate.